An internal-tools developer maintains a dashboard showing the status of every software service her company uses. For Claude, an admin opens claude.ai settings once a week and copies security results into the dashboard by hand.

The Compliance API can supply that data directly. Since November 5, 2026, it includes Security posture data, in beta for Claude Enterprise organizations. One endpoint returns an organization's current Security posture results:

```
GET /v1/compliance/organizations/{organization_id}/security_posture
```

The dashboard can call it with the organization's ID in the path and replace the weekly copying.

History comes from a different place. The Activity Feed, the Compliance API's record of activities, logs changes to attestations made on the **Security posture** page in claude.ai **Organization settings**. The endpoint shows where things stand at present, and the Activity Feed shows changes to attestations.